**Q: My hunch is that tightening a validator in terraform-provider-anthropic counts as a break even when the schema types stay the same. Am I right?**

Yes. The Anthropic Terraform provider's REVIEW.md lists narrowed validation among the changes that make a configuration no longer valid. Its examples are a value dropped from an enum, matching made case-sensitive, a new length, range, pattern or cross-attribute rule, and `ValidateConfig` or `ModifyPlan` rejecting a value. One allowed case can apply, subject to its conditions: a new plan-time error where every rejected plan already fails at apply on the base branch. The same class also lists making an attribute sensitive, because outputs that expose the attribute fail. REVIEW.md calls that one mild but still wants the reviewer to say so.